**Q: For the peer table in an initiating-coverage report, I assumed listing the peers with their multiples was enough. Is it?**

It is not enough. Task 5 (Report Assembly) of the initiating-coverage skill, in Anthropic's financial-services repository, marks the Comparable Companies table as critical and tells Claude to verify that the statistical summary is included. Those summary rows are Maximum, 75th Percentile, Median, 25th Percentile and Minimum.

The table covers 5-10 peer companies plus the target company, taken from the Comparable Companies tab of the Excel model. Its columns are Ticker, Market Cap, EV/Revenue (LTM and NTM), EV/EBITDA (LTM and NTM), P/E (NTM), Revenue Growth and EBITDA Margin. EV stands for enterprise value, LTM for last twelve months and NTM for next twelve months.